After a dropped connection to a Claude Managed Agents session, the TypeScript reference custom tool loop does not carry over what it learned from the previous stream. It discards its record of seen events, tool calls and call states, then derives all three again from the session's whole history. This happens each time it reconnects, which keeps the result independent of earlier streams. The replay, handled here by the loop's `track` function, reads from `sessions.events.list` on the beta sessions client.

```typescript
for await (const event of sessions.events.list(session.id)) track(event);
```